Fatima administers the laptops at a small design agency. A developer asks to add a Claude Code extension and argues that it must be safe because it appears in a public listing. Fatima wants to know what being listed actually proves.

The extension is a Claude Code plugin, and the listing is a marketplace, a shared source that plugins resolve through. A plugin gets onto the community marketplace because the person who wrote it sent it to Anthropic. The official marketplace is curated on its own separate track. Being listed is not the same as being trusted, though, and a plugin runs code on the machine with the user's privileges. Fatima's rule for the agency is therefore to install plugins and add marketplaces only from sources that they truly trust, and to check what a plugin actually does before turning it on.